**Exchanging a creator's email for credentials**

Some credential exchanges need an email address rather than a user ID. In a Claude Code self-hosted environment (public beta for Team and Enterprise plans), a runner's wrapper script can get the creator's email from the session token, but it has to cope with finding nothing: whether the email is present depends on the creating surface having recorded it. Sessions dispatched from the CLI are one kind that can arrive without it. The claim to read from the `self-hosted-runner decode-token` output is `.act.email`.